Priya runs a small pottery studio and watches her expenses closely. She likes the idea of paying yearly for Claude Pro, yet she hesitates to click anything, worried she might commit before she knows what a full year costs.

She gets to see the number first. When a Claude Pro subscriber moves from monthly to annual billing, the annual price appears for review before the final confirmation. Priya opens Settings > Billing, clicks "Adjust plan" next to her Pro subscription details, and selects "Get Pro annual plan" on the upgrade page. The screen after that displays the annual price. Only after looking it over does she reach the last step, clicking "Confirm subscription," which moves her billing period to annual immediately.